# Incident review: the chat service that stopped compacting

**System.** A Python chat service used background compaction, the beta Messages API feature that requests a conversation summary while the chat continues (beta `compact-2026-09-04`). It ran on Claude Sonnet 5.5, chosen because it is one of six models listed for the feature on every supported platform, along with Claude Opus 5.5, Opus 5, Opus 4.8, Sonnet 5 and Haiku 5.5.

**What happened.** One long conversation kept growing and never sent another compaction request.

**Cause.** `pending` held the future for the compaction request, `sent` held the number of messages it carried, and new requests started only when `pending is None`. The handler looked like this:

```python
if pending is not None and pending.done():
    summary = pending.result()
    if summary.stop_reason == "compaction":
        history[:sent] = [{"role": "assistant", "content": summary.content}]
        pending = None
```

One response came back with a different `stop_reason`. Skipping the swap was correct: as in the regular compaction loop, a response with no compaction block must leave the history alone. The mistake was the placement of `pending = None`. It ran only on success, so the finished request looked open forever.

**Fix.** Clear the marker whenever the request has completed:

```python
if pending is not None and pending.done():
    summary = pending.result()
    if summary.stop_reason == "compaction":
        history[:sent] = [{"role": "assistant", "content": summary.content}]
    pending = None
```

A response without a block ends that attempt. Nothing is in flight afterwards, so the service is free to submit a fresh compaction request the next time its size check passes, using the history as it then stands.